**Q: Two of our services use different major versions of Anthropic's Java SDK. A colleague says that could mean they're talking to different Claude API versions. Is she right?**

She could well be. Each major version of an Anthropic client SDK sends one API version by default, so the major version that a service depends on decides its default API version. Services on different majors can therefore end up on different API versions. The way to move to a newer API version, such as `2026-10-21`, is to upgrade to a new major version of the SDK. This rule isn't specific to Java (`com.anthropic:anthropic-java`). It holds for Anthropic's client SDKs in general, so check the major version of each one that you depend on.